**Questions and Answers: Selective Presentation in the Claude for Financial Advisors SEC Checklist**

These answers reflect the SEC Compliance Checklist for Client-Facing Content, the July 2026 reference for the compliance skill in Anthropic's Claude for Financial Advisors plugin. The numbered prohibitions belong to Rule 206(4)-1(a) of the SEC Marketing Rule.

**Can an advertisement describe only the benefits of a service?**
The fourth general prohibition flags potential benefits discussed without fair and balanced treatment of material risks or limitations.

**What about highlighting past winners?**
Cherry-picked winners are the checklist's example for the fifth prohibition, which flags references to specific investment advice that are not fair and balanced.

**Does the choice of results or dates matter?**
It does under the sixth prohibition, which covers including or excluding performance results, or presenting time periods, in a manner that is not fair and balanced.

**May an adviser show part of a portfolio, or some portfolios and not others?**
Extracted performance has to provide, or offer to provide, the total portfolio's results. Related performance has to include all related portfolios or meet the carve-out criteria.

**When can predecessor performance be used?**
The checklist looks for sufficiently similar personnel and accounts, with disclosures included.

**Does fairness apply to third-party ratings?**
The adviser needs a reasonable basis to believe that the survey methodology was fair, which means favorable and unfavorable responses were equally easy to give. The adviser also discloses the rating's date and period, who provided it, and whether compensation was paid in connection with obtaining or using it.

**Is there a catch-all?**
The seventh prohibition flags content that is otherwise materially misleading.